# Exercise: spot the fault in these wait tool entries

The wait tool is part of async tools on the Claude Messages API (Claude Opus 4.8 and newer, no beta header of their own). Claude calls it when it has nothing to do or say until a running tool call delivers a result. Decide whether each `tools` entry is valid.

```json
{ "type": "wait_20261101", "name": "pause" }
```

```json
{ "type": "wait_20261101", "name": "wait", "strict": true }
```

```json
{ "type": "wait_20261101", "name": "wait", "max_wait_seconds": 90000 }
```

```json
{ "type": "wait_20261101", "name": "wait" }
```

A fifth case: the fourth entry sits in `tools` beside a custom tool that is also named `wait`.

## Answers

1. **Invalid.** The name is always `wait`, just as the type is always `wait_20261101`.
2. **Invalid.** The API returns a 400 error for `strict` on this tool, and likewise for `defer_loading`, `allowed_callers`, `eager_input_streaming` and the other optional tool properties. The exception is `cache_control`, which is optional here as on any tool.
3. **Invalid.** `max_wait_seconds`, the longest a single wait can last, is an integer number of seconds from `1` to `86400`, and 90000 falls outside that range. A valid value such as `600` is only reported to Claude. The API doesn't enforce it, so the application must apply the limit.
4. **Valid.** `max_wait_seconds` can be left out.
5. **Invalid.** `tools` can't contain both. A custom `wait` also doesn't count as the wait tool when it appears alone, so the fix is to give the custom tool a different name.